While preparing storage for a podcast show-notes generator, a developer finds a full Terraform listing in Anthropic's documentation and pastes it into a repository, ready to run. That copy shouldn't be deployed. It's published for reading, and `o-xxxxxxxxxx` in it is a placeholder for Anthropic's AWS organization ID.

The listing is `customer-bucket-setup.tf`, the Terraform setup file for a customer-held bucket under Enterprise Frontier Safeguards (EFS) on Claude Platform. It creates one Amazon S3 bucket that holds retained data, transcripts and review files, a KMS key that encrypts the bucket, and seven IAM roles through which Anthropic works in it. The published version is useful for inspecting each role's policy in advance. For the real apply, the developer discards the pasted copy and uses the file that the Claude Console provides.